Claude's suggestions of connectors to add and Claude's suggestions of skills and plugins are treated differently under the HIPAA configuration, which the Primary Owner of a HIPAA-ready Claude Enterprise organization applies to Claude Code (local mode) and Cowork (local mode). Connector suggestions are not available. Skill and plugin suggestions are off until an Owner turns on the setting named Skills, and Anthropic's Business Associate Agreement (BAA) does not cover them once they are on.